The "Update" button next to the payment method in a Claude Team plan's Billing Settings opens the payment update form. That form should include a field for the Tax or VAT ID. To add or change the ID after signup, open Billing Settings, click "Update", enter or modify the Tax or VAT ID in that field, and save the changes. The result applies to future billing cycles only.